**Setting up reviews of code with Claude Code**

Reviewing code is one of three activities that Claude Code is described as supporting, alongside writing code and shipping it. A developer who uses this Anthropic terminal coding product and wants a dedicated feature for reviewing can set one up. The feature is called Code Review, written with capital letters as a feature name, and it is set up for Claude Code.